A missing or vague set of escalation rules means a team's practice profile needs editing, since the cold-start interview of Anthropic's commercial-legal plugin should have recorded them. Those rules are expected under the heading `## Escalation` in `~/.claude/plugins/config/claude-for-legal/commercial-legal/CLAUDE.md`. The skill that reads the matrix from that heading, and that instructs Claude to point out the gap when the heading is absent or unclear, is escalation-flagger, part of the anthropics/claude-for-legal repository.